The C# `Anthropic` package first uses Claude API version `2026-10-21` at version 13.0.0. Six related packages need that release at their own version 1.0.0: `Anthropic.Bedrock`, `Anthropic.Vertex`, `Anthropic.Foundry`, `Anthropic.Aws`, `Anthropic.GoogleCloud`, and `Anthropic.Mcp`. A project that uses any of them should move it to 1.0.0 in the same upgrade. An earlier version still installs next to 13.0.0, but it can fail when it runs. Calls to models numbered 4.6 or lower on Amazon Bedrock should stay on their current SDK version.